A freelance web developer named Tomás wanted to fix an expired Slack sign-in without leaving the café. From the browser tab controlling the Claude Code session on his home computer, he typed `!claude mcp login "claude.ai Slack"` and expected it to execute as a shell command. It reached Claude as ordinary chat text.

That is how Claude Code's Remote Control behaves. Remote Control lets the Claude mobile app or claude.ai/code drive a session that runs on your own machine, but a line sent from the app or the web that begins with `!` goes to Claude as a message. It doesn't run in shell mode, so `claude mcp login` can't be run from there. Tomás needs a real terminal on the computer hosting the session, such as an SSH connection, where he can run `claude mcp login "claude.ai Slack" --no-browser` and then open the link it prints.